If a create call were resent after a timeout or a 5xx error, the application could end up with two copies of the same resource. The Anthropic Rust SDK (beta) guards against this by limiting automatic retries on some of its Claude API create methods. Those methods get another attempt only when the response was a 429 or when no connection could be made. An example of a method under this rule is `client.messages().batches().create()`.